# Planning memo: what to measure before speeding up a Claude-powered tutoring app

**Situation.** Students type a question and wait for an explanation from the Claude API. Two changes are proposed, a different model and streaming. They address different parts of the wait, so this memo pairs each one with a metric.

## Proposal A: switch to Claude Haiku 5.5

Model selection is one of the most direct routes to lower latency. Anthropic's models differ in capability and performance, and the right one depends on what the application requires in speed and in output quality. Where speed is critical, Claude Haiku 5.5 (`claude-haiku-5-5`) gives the fastest response times while maintaining high intelligence.

*Metric: baseline latency.* This is the time that a model takes to process the prompt and generate the response, without considering input and output tokens per second. It offers only a general idea of model speed. Because the choice also turns on quality, we will read sample explanations alongside the timings.

## Proposal B: stream the explanations

Streaming allows the response to start flowing back before the full output is complete. Students would see the explanation in real time, and that can significantly raise perceived responsiveness. Our code could also process output as it comes in, updating the lesson view or doing other tasks in parallel.

*Metric: time to first token (TTFT).* TTFT is the interval from sending the prompt until the model generates the first token of its response. It is particularly relevant when streaming is used to give people a responsive experience, which is the aim here.

## Summary

| Change | Metric to report | Question it answers |
|---|---|---|
| Claude Haiku 5.5 | Baseline latency | How fast is the model in general? |
| Streaming | TTFT | How long until the first token is generated? |